About once a day Camila, a QA engineer, retypes her full login in the browser before she can message the coding session on her workstation. A colleague only touches a fingerprint sensor.

Their organization requires Trusted Devices for Claude Code Remote Control, an off-by-default setting on Pro, Max, Ultra, Team, and Enterprise plans. Once a sign-in passes 18 hours, the next Remote Control interaction shows a single Face ID, Touch ID, Windows Hello, or passkey prompt, unless claude.ai accepts the browser's device-bound sign-in. Confirming presence or signing in again both refresh the sign-in.

Confirming in a browser or the desktop app needs a passkey on the account that works on that device. Camila has none, so she signs in again. She can add one at claude.ai/settings/account#passkey. On a phone, members without biometrics also sign in again.